A research operations manager at an asset management firm is drawing up a shortlist of financial data add-ons for Claude. For each candidate he records how many tools it offers and what ground they cover.

His entry for the Aiera plugin in the Claude marketplace shows 18 tools. Grouped by the subjects in their names, they fall into eight areas. Indexes have two tools and sectors have one. Events have three, and Third Bridge events have two more of their own. Equities, filings and watchlists have two tools each. Company documents form the largest group, with four. Those counts add up to the 18 on the listing. All of them sit under the plugin's stated purpose, which is access to Aiera's financial data APIs. He also notes the listing's caution that Anthropic cannot verify that the tools will not change.